**`workspace_id` in the Claude API Get Workspace endpoint**

`workspace_id` is the only path parameter of Get Workspace, the beta Claude API endpoint that retrieves a single Workspace. Its type is string, and its value is the ID of the Workspace to fetch. It fills the placeholder at the end of the route:

```
GET /v1/organizations/workspaces/{workspace_id}
```

In a curl command the value can come from a shell variable, giving a URL such as `https://api.anthropic.com/v1/organizations/workspaces/$WORKSPACE_ID`.